# Lecture Notes: Declaring Claude Managed Agents Resources as Files

**Main idea.** Managed Agents resources can be described as files in a repository and synced to the Claude API by `ant apply`, a command of Anthropic's `ant` CLI. This is the recommended flow for defining them.

**What it covers.** Six kinds of resource, each normally in a directory of its own:

| Kind | Usual directory | Unit on disk |
|---|---|---|
| Agents | `agents/` | one file |
| Environments | `environments/` | one file |
| Skills | `skills/` | one directory |
| Memory stores | `memory_stores/` | one file |
| Vaults | `vaults/` | one file |
| Deployments | `deployments/` | one file |

**What one run does.** It prints a plan, creates or updates whatever differs, and records each resource's ID in `claude-lock.json`. That lock file gets committed, since the next run uses it to update the same resources instead of creating duplicates.

**Prerequisite.** The CLI must be version 2.18.0 or later, which `ant --version` confirms. Earlier releases can refuse to apply some agents and deployments.

**Three invocations to know.**

```sh
ant apply --dry-run -v agents/summarizer.md environments/cloud.yaml
ant apply agents/summarizer.md environments/cloud.yaml
ant apply
```

The first is read-only: it prints the plan with every field and changes nothing. The second prints the plan and then asks (y)es / (n)o / (d)etails, a prompt that needs a terminal. The third takes no file arguments and is meant for later runs, when it reconciles every file that `claude-lock.json` already tracks.

**Edge case.** With no terminal, as in a coding agent's shell, `ant apply` prints the plan and exits. It applies only with `--yes`, and a coding agent adds that flag only after the user has seen the dry-run plan and approved it.